A solo founder has a working prototype of Zoom calls inside his coaching site, with both credentials sitting in the browser JavaScript. Launch is next week, and he asks whether he can ship without running a server.

The `build-zoom-meeting-sdk-app` skill in the Zoom plugin in Anthropic's anthropics/knowledge-work-plugins repository says a backend is required for production web use of the Zoom Meeting SDK. Its rule is "Never expose SDK Secret in client code." The signature needed to join, a JWT signed with that secret, is therefore generated server-side.

The skill's Node.js example is a `POST /api/signature` endpoint. These are its first and last steps, with the signing omitted:

```javascript
app.post('/api/signature', (req, res) => {
  const { meetingNumber, role } = req.body;
  // build and sign the JWT here
  res.json({ signature, sdkKey: process.env.ZOOM_SDK_KEY });
});
```

It accepts `meetingNumber` and `role`, and returns the signature and `sdkKey`, never the secret.